Claude Platform on AWS provides adaptive thinking, the mode where Claude determines per request whether to think and for how long, in both the Messages API and Managed Agents. Each API supports Claude Fable 5.2, Fable 5.1, Fable 5, Opus 5.6, Opus 5.5, Opus 5, Opus 4.8, Opus 4.7, Opus 4.6, Sonnet 5.6, Sonnet 5.5, Sonnet 5, Sonnet 4.6, and Haiku 5.5. No Claude Mythos model is listed for the feature on this platform.